**A colleague told me the per-trial analysis write-up in the Clinical Trial Forecast skill is capped at 2,500 words and starts with a fixed header line. Is that right?**

Your colleague has it right. The skill's `trial_checklist_condense` prompt, which condenses one trial's item-level analysis, calls that write-up `analysis_markdown` and sets its length at "<= 2,500 words." The document opens with a title line in this form:

```
NCT · acronym · asset (mechanism) · sponsor · phase · status
```

NCT is the trial's registry id. The acronym follows, then the asset with its mechanism in parentheses, and then the sponsor, phase and status, each separated by a middle dot. The trial card that the same prompt produces has a much smaller limit of 250 words.